**Q: I'm writing a logger that accepts the result of whichever built-in Claude Code tool just ran. Does the TypeScript Agent SDK have one type covering them, or do I build a union myself?**

Use `ToolOutputSchemas`, the union of tool output types exported from `@anthropic-ai/claude-agent-sdk/sdk-tools`.

```typescript
import type { ToolOutputSchemas } from "@anthropic-ai/claude-agent-sdk/sdk-tools";

function logResult(output: ToolOutputSchemas) {
  console.log(output);
}
```

Its members include `AgentOutput`, `ArtifactOutput`, `AskUserQuestionOutput`, `BashOutput`, `FileEditOutput`, `FileReadOutput`, `FileWriteOutput`, `GlobOutput`, `GrepOutput`, `McpOutput`, `MonitorOutput`, `NotebookEditOutput`, `ProjectsOutput`, `TodoWriteOutput`, `WebFetchOutput`, `WebSearchOutput` and `WorkflowOutput`. The union also covers the Cron types (such as `CronCreateOutput`), the Task types (such as `TaskGetOutput`), plan mode (`EnterPlanModeOutput`, `ExitPlanModeOutput`), worktrees (`EnterWorktreeOutput`, `ExitWorktreeOutput`) and MCP resources (such as `ReadMcpResourceOutput`).